**My report shows blank survey names**

*Our dashboard reads `survey_name` from `claude_survey_created` events in the Claude Compliance API to label surveys. Every value is empty. How do I get the names back?*

You can't get them from this field. On the `claude_survey_created` activity in `GET /v1/compliance/activities`, `survey_name` is deprecated and is always empty, because the name of an in-app survey is no longer recorded. Switch your dashboard to `survey_id`, a tagged ID that looks like `"srvy_01HX..."`. It is the supported way to identify the survey. The same field appears on the other survey activities, such as `claude_survey_closed`, `claude_survey_deleted` and `claude_survey_response_submitted`, so it also lets you group records that belong to one survey.